Everyone at a property management firm agrees that a maintenance-triage agent is a valuable idea, so the CTO is being pressed to assign engineers on Monday. Anthropic's forward deployed engineering (FDE) team would check one more thing first, because a use case can be agent-shaped (a good fit for an agent) and valuable but still not ready to build. The readiness checkpoint in "How Anthropic's engineers turn ideas into AI agents" (December 7, 2026) looks at what the build will require. It asks whether each of five items is in place or has a firm date: systems and environments, process knowledge, data access, people, and security and compliance. Only then is a dedicated team assigned. A use case that is agent-shaped but not yet ready goes to Delay, with a short list of what needs to change.